A security engineer named Idris supports five organizations that sit in one Claude for Government tenant. He got an admin API key (a read-only credential for scripts) from one organization's admin portal and expected his dashboard to fill with activity from all five. Only one shows up.

Nothing is broken. A key created in the organization admin portal is limited to the organization it was made in. Reading across a tenant takes a different kind of key, and which one depends on the data:

- For audit events from every organization in the tenant, Idris needs a tenant-wide key for the Compliance API.
- For usage and estimated cost across the tenant's organizations, he needs a tenant usage key.

Because his dashboard tracks audit events, the tenant-wide Compliance API key is the one for him to request.